**When can an MCP redirect URI skip HTTPS?**

A redirect URI in a Model Context Protocol (MCP) authorization flow is acceptable in two forms: it uses HTTPS, or it is `localhost`. Any redirect URI that is neither breaks a MUST in the 2026-07-28 MCP specification. Authorization server endpoints have one option only, since every one of them MUST be served over HTTPS. Both rules are given as specifics of a broader obligation, namely that implementations follow OAuth 2.1 Section 1.5, "Communication Security".